**Replacing a home-made "keep going" wrapper**

A two-person team runs a Ruby tool that turns interview recordings' transcripts into long articles. Around every Claude call sits a wrapper that notices an unfinished answer and tries to pick it up again. They want to know whether the SDK now has parts made for resuming.

Version 2.25.0 of the Anthropic Ruby SDK (2026-12-22) added two. One is a middleware class named `BetaAutoResumeMiddleware`. The other is in threads, which gained the ability to resume a turn from its token.

Both arrived in the release that added support for resumption, in which a response that stopped at a limit is continued by sending the `resumption-2026-10-08` beta and enabling `resumption`. The team needs 2.25.0 to use the middleware or token-based turn resumption, since that is the release that introduced them.